**I'm a first-year associate, and my instinct is to avoid drawing attention to the opponent's strongest point. How does the brief drafting skill in Anthropic's litigation plugin handle that?**

It takes the opposite approach. In the litigation-legal plugin of Anthropic's claude-for-legal repository, the `brief-section-drafter` skill tells Claude that an argument section should address the other side's best counterargument and should not hide from it.

The skill's stated reason is credibility with the court: "a brief that ignores the obvious counter is a brief the judge doesn't trust." When you ask it to draft an argument section, Claude's instruction is therefore to bring the opponent's strongest response into the draft and deal with it there.